Marisol teaches introductory statistics at a community college. Over lunch, a colleague from the art department describes how AI has changed studio classes, and none of it matches what Marisol sees in her own classroom. She wants a structured way to think about why the effects differ so much from one subject to another.

Claude Academy has a lesson on this question. "AI's impact and your discipline" belongs to the course on teaching AI Fluency, and its video examines how AI affects different disciplines in unique ways. It looks at three areas: curriculum (what is taught), pedagogy (how it is taught), and assessment (how learning is evaluated). Marisol can watch the video, read the key takeaways, and then work through the lesson's exercise with Claude to analyze the changes in statistics specifically.